A team that moves its application from one Claude model to another, say from `claude-sonnet-4-6` to `claude-opus-5-6`, does not lose the ability to get OpenTelemetry spans from its client code. No model is excluded from SDK tracing, the Anthropic SDK feature that emits one span per request sent. The availability questions worth checking concern the platform and the API (Messages API or Managed Agents), since model choice places no limit on this feature.